Creating new Claude Code managed settings carried two cautions in Claude Desktop's notice of 2026-12-02. WSL sessions on Windows would halt under a new managed settings file until allowed, and keeping Desktop's policy called for `"merge"` as the value of `parentSettingsBehavior`. Administrators might create such a file, or use an MDM policy, to reach people with an outside account or their own provider. The goal was to block the experimental Code Mode for them too, with `CLAUDE_CODE_EXPERIMENTAL_CODE_MODE` at `0`.